`strict: true` and `input_examples` are rejected with an `invalid_request_error` on the client toolset entries `computer_toolset_20260801` and `browser_toolset_20260801` in the Claude API. The same error applies to a code execution caller in `allowed_callers`, so programmatic tool calling is unavailable for these toolsets and only `["direct"]` is accepted. A `tool_choice` of type `tool` that names the toolset or one of its members is rejected too; use `auto`, `any` or `none`.